Diego is chasing one failing check in the code that prepares prompts, and he would like to rerun only the file that contains it after each edit, without going through the whole suite. The project is the Claude Code base action in anthropics/claude-code-action, a GitHub Action that runs Claude Code within GitHub workflows.

In the base action, a single test file is run by passing its path to Bun, the runtime that the project uses. The action's CLAUDE.md gives this example:

```
bun test test/prepare-prompt.test.ts
```

With no path, `bun test` is the general command for running tests. Adding the path narrows the run to that specific file, here `test/prepare-prompt.test.ts`. Diego can repeat the narrower command while he works on the fix and then run plain `bun test` when he is finished.